Priya built a study tool where university students upload lecture handouts and get revision notes back from Claude. Most uploads are a few pages long, but during exam season someone drops in an entire 500-page textbook. Some of those requests fail because they are too long for the model, and the ones that succeed cost far more than she planned for a single set of notes.

Token counting in the Claude API suits this kind of unpredictable input. Tokens are the pieces a model splits text into, and a longer request costs more. Her app can ask the API how many input tokens a request contains before sending it, using `client.messages.count_tokens()` in Python with the same model and messages as the real request. If the number won't fit the model or exceeds what one summary should cost, the app stops the request and asks the student for a shorter file.